Adding a certificate authority (CA) to an MCP tunnel in Claude Enterprise, looking at the tunnel's CAs, or revoking one are actions that the tunnel stack's setup component performs with a short-lived credential. That credential lasts 1 day or 7 days and plays no part in a running install, so revoking it after setup is an Owner's upkeep task. This is the setup token.